A second-year clinic student finds that her drafts follow statewide formatting rather than the county court's, and that client letters sound generic. Her professor recalls sharing only six documents at setup.

That count explains it. In the legal-clinic plugin from Anthropic's claude-for-legal repository, the `cold-start-interview` skill adds a `> LIMITED DATA` note at the top of CLAUDE.md, under the written-on date, when fewer than 10 materials were shared across the interview. The note states how many materials the profile was written from and says downstream skills "will operate but outputs will be thinner":

- `/ramp` covers commands but not clinic-specific procedures.
- `/draft` uses state defaults instead of local formatting.
- `/client-letter` uses generic templates.

The note advises collecting more exemplars and then re-running setup to sharpen calibration, which the professor does with:

```
/legal-clinic:cold-start-interview --redo
```